"Build observable systems that explain themselves" is a design practice in Anthropic's guide "Building effective AI agents." The guide says that AI systems are non-deterministic and reason opaquely. Beyond structured logging, centralized monitoring and distributed tracing, they therefore raise observability challenges that traditional application performance monitoring tools weren't designed to handle. Examining a stack trace is not enough when an agent fails. Teams need visibility into prompt chains, model decision paths, retrieval contexts, token consumption and the entire reasoning workflow, so they can understand why the model made specific decisions and how context flowed through multi-step reasoning chains.